Git attributes that rewrite file contents, including `filter` and its use for Git LFS, halt Claude plugin directory validation when they are set at the repository root, above the plugin folder, or within it. The plugin folder is the one with `.claude-plugin/plugin.json`. Two other attributes, `export-ignore` and `export-subst`, face a wider ban and may not appear anywhere in the repository. When the developer portal shows **Couldn’t validate that repository**, the places to look for these attributes are the repository's `.gitattributes` files.